An Ask Claude conversation in the Claude for Government admin portal is held in the administrator's browser tab. It stays there until one of two things happens: the administrator reloads the page, or clicks **Start over**. The Claude for Government service doesn't log or keep the questions or answers from the panel.